**Worked example: nesting a Claude session call inside your own PHP span**

A PHP service summarizes open issues by sending a user message to a session through the beta sessions API of the Anthropic PHP SDK. The team already uses OpenTelemetry and wants the Claude API's span to show up in the same trace as its own work. A span is a timed record of one operation, and a trace is a tree of spans.

The technique is to make the SDK call while one of the service's spans is active. Here `$client` is an `Anthropic\Client` and `$session` is an existing session.

```php
use OpenTelemetry\API\Globals;

$tracer = Globals::tracerProvider()->getTracer('my-service');
$span = $tracer->spanBuilder('summarize_issues')->startSpan();
$scope = $span->activate();

try {
    $client->beta->sessions->events->send(
        $session->id,
        events: [
            [
                'type' => 'user.message',
                'content' => [['type' => 'text', 'text' => 'Summarize the open issues']],
            ],
        ],
    );
} finally {
    $scope->detach();
    $span->end();
}
```

`Globals::tracerProvider()` supplies a tracer named `my-service`, which starts a span called `summarize_issues`. Calling `activate()` makes it the current span and returns a scope. The `send` call takes the session ID first and then an `events` list, holding one `user.message` event with a single text block. The `finally` block detaches the scope and ends the span whether or not the call throws.

Three levels of nesting result: `summarize_issues` is outermost, the SDK span sits inside it, and the API span sits inside the SDK span.